**I remember batch discounts only covering the prompt side. My nightly Claude job generates long reports, so output dominates. Is batching pointless for me?**

Batching fits that job well. The Claude Batch API, which processes large volumes of requests asynchronously, takes 50 percent off both input and output tokens.

On Claude Sonnet 5.6, standard prices are $2 input and $10 output per million tokens, and batch prices are $1 and $5. A night with 4 million input tokens and 10 million output tokens costs $108 at standard rates and $54 through the Batch API.

Processing is asynchronous, so it suits work where nobody is waiting on an immediate reply. Prompt caching multipliers stack with the batch discount, but fast mode is not available with the Batch API.